**Q: Claude just told me something that turned out to be flat wrong. Is there a name for this, or is my account broken?**

A wrong answer of this kind is a known behavior, and it has a name: "hallucinating" information. In its attempt to be a helpful assistant, Claude can occasionally produce responses that are incorrect or misleading. Anthropic describes hallucination as a byproduct of current limitations in frontier Generative AI models, so it comes from the technology itself. If a particular reply was off, you can mark it with the thumbs down button to tell Anthropic it was unhelpful, and you should carefully check any high-stakes advice before acting on it.